**Is the provider address hashicorp/anthropic?**

*I split our Anthropic resources into modules and `terraform init` now fails while searching for `hashicorp/anthropic`. Is that the provider's real name?*

No. The source address of the Anthropic Terraform provider is `anthropics/anthropic`. Terraform searches for `hashicorp/anthropic` when a module uses the provider without saying where it comes from, and `terraform init` fails as a result.

Add this to every module that uses the provider's resources or data sources:

```hcl
terraform {
  required_providers {
    anthropic = {
      source = "anthropics/anthropic"
    }
  }
}
```

The declaration has to be in that module's own `required_providers` block, so repeat it in each of your new modules.